Having inherited the automation for a campground-reservation assistant, a new hire finds two scripts that manage the same MCP tunnels on Claude Platform (research preview) through different paths. Both run successfully, and she cannot tell which to build on.

The script calling `/v1/organizations/tunnels` uses the previous Admin API surface, which carries a deprecation notice. It continues to work during a migration window, which explains why it still succeeds. The script calling `/v1/tunnels` uses the current Tunnels REST API and is the one to extend. Migrating the older script means changing three things:

| Item | Deprecated | Replacement |
| --- | --- | --- |
| Path | `/v1/organizations/tunnels` | `/v1/tunnels` |
| Beta header | `mcp-tunnels-2026-05-19` | `mcp-tunnels-2026-06-22` |
| Scope | `org:manage_tunnels` | `workspace:manage_tunnels` |

The scope is that of the Workload Identity Federation (WIF) token, and the beta value is sent in the `anthropic-beta` header.